One request currently retrieves every day of an organization's requested activity series, with no follow-up pages to fetch. The response still has the `data` and `next_page` fields found on other analytics list endpoints, yet the cursor comes back null, leaving nothing to pass in the optional `page` parameter. This describes the Claude API's beta Get Activity Summaries endpoint, `GET /v1/organizations/analytics/summaries`, which is offered to Claude Enterprise organizations and called with a `read:analytics` API key.